**Q: In an agent-run modernization, our domain experts still need to read every final diff, right?**

Not according to Anthropic's guide "How to prepare for AI-driven code modernization projects" (September 23, 2026). It says subject matter experts (SMEs) won't read every final diff, though their judgment remains the scarce input. Make it easy for them to go straight to changes in the highest-risk tiers, and to the flagged agent decisions within each one, without wading through large diffs. A small number of expert hours then covers the riskiest changes. The guide also advises designing the output format with reviewers: agree on what information and format make review fastest and which signals give more confidence, and have them review early sample outputs in Step 5, when the agentic workflow is built and refined.